Step 2 of `/debug-zoom`, the debugging skill in the Zoom plugin for Claude, concerns gathering evidence. Once the failing layer of the Zoom integration has been identified, the skill instructs Claude to "Ask for the minimum missing evidence" and lists what that can be: the exact error, the platform, the request/response, the event payload, or the code path. The wording limits the request to what is missing and to the minimum of it.